A treasury analyst at a blockchain gaming studio has a long list of unnamed wallets and no clue who owns them. A bare address tells her little, and she wants to see how much money moved in each direction.

The workbook made by the `tres-export-3rd-party-contacts` skill, from the TRES Finance plugin for Claude Code, includes an enrichment tab named "Address details" to help identify who each address belongs to. Its seven columns are Contact Address, Network, Inflow Txs, Outflow Txs, Inflow USD, Outflow USD and Total USD. "Txs" stands for transactions.

Rows are sorted by Total USD descending, matching the order of the "Contacts" tab. In the skill's example, address `0xABC...` on EVM shows 142 inflow and 38 outflow transactions, with 1,240,500 in, 890,200 out and 2,130,700 in total.